"Close your personal account," under Settings > Account, is where a voluntary move of a personal Claude account into a Team or Enterprise organization begins. Despite the label, nothing closes until the user confirms. The migration has to be started in Claude on the web or Claude Desktop, since the mobile apps can't start one, and from the organization account. The entry doesn't appear in the personal account, even for the owner of the Team organization. Clicking your initials or name in the lower left corner switches accounts.